# Worked example: five reads in a Claude Desktop Code session

An administrator lists `~/projects` in `allowedWorkspaceFolders` and sets `blockReadsOutsideWorkingDirectories` (Claude Desktop 1.46388.1 or later, Claude Code v2.1.257 or later). A user starts a local session in `~/projects/site`. The working directories are that folder plus the allowed root, `~/projects`.

**1. A file tool reads `~/notes/todo.txt`.** It refuses. Under the block, Claude's file tools decline reads outside the working directories in every permission mode.

**2. The user `@`-mentions `~/Downloads/spec.md`.** Claude can't read it, and attaching it to this local session gives the same result. The user should first move it into the session's folder or an allowed folder.

**3. A sandboxed shell command reads `~/notes` on macOS.** With the sandbox running, the home directory is hidden from shell commands, as are other users' home folders and mounted volumes. Approving the command doesn't reveal it. Had the root been `~` or `/Users`, the home directory would have stayed readable.

**4. A shell command reads outside on a device with no running sandbox.** It needs approval if Claude Code recognizes it as reading outside the working directories or can't analyze its command line.

**5. `python3 report.py` opens an outside file, again with no sandbox.** No prompt appears when the permission mode or permission rules allow the command, because Claude Code can't see what a running script reads.

Considered separately, `allowedWorkspaceFolders` keeps the file tools inside the roots, except for reads of plugin files and, in a local session, of Claude Code's own plan files, which the tools can also write in Plan mode.